An agent's latest memory edits in a self-hosted Claude Managed Agents session can reach the store as soon as the session turns idle, with no tool call needed. Downloads from the store and deletions don't happen at that moment, and absent new tool calls the next sync is the final one at session end or at the idle limit. This immediate upload on idle is a behavior of SDK workers, meaning `EnvironmentWorker`. Memory stores on self-hosted environments are a beta feature.